**Exercise: which hostnames does one proof cover?**

A team runs a Sign in with Claude OAuth app, a beta feature configured in the Claude Console. Its homepage is `https://www.example.com`. Its one redirect URI, the address the browser returns to after sign-in, is hosted by an authentication vendor on `login.example.net`. The organization isn't invoiced by Anthropic, so ordinary review rules apply.

**Part 1. What must be proven to publish?** Strip the leading `www.` from the homepage's hostname and you have the app's domain, `example.com`. Nothing else needs proof. The vendor's `login.example.net` may stay unproven at this stage, because a redirect URI can be on a different domain from the homepage.

**Part 2. What does that proof include?** It includes `example.com` itself and subdomains such as `app.example.com`. The team won't need to repeat it later, since a proven domain keeps that status.

**Part 3. The app is now live. Classify each new redirect URI.**

| New URI's host | Allowed? | Review? |
| --- | --- | --- |
| `app.example.com` | Yes, covered by the existing proof | No |
| `eu.example.net` (unproven) | No, it must be on a proven domain | Not reached |
| `example.org`, after proving it | Yes | Yes |

The second row differs from Part 1 because, once the app is live, every new URI that isn't local needs a proven domain, as does the homepage. The exemption from review for a URI that shares a domain with a registered redirect URI only works when that domain is proven. The third row shows that proof and review are separate: `example.org` shares a proven domain with neither the homepage nor a registered URI, so adding it sends the app to review.